**Half a file that parses as a whole object**

A response can end while Claude is partway through a tool argument, for example at the `max_tokens` limit. With `eager_input_streaming` enabled on a Claude API tool, the fragment received so far usually parses as a valid partial object, so a `write_file` tool could save an incomplete file without any warning. The safeguard is to look at why the response stopped. Any stop other than a tool call can leave input unfinished, which is why execution should be conditional on `stop_reason == "tool_use"`.